**Getting the memory versions of a memory store on Amazon Bedrock**

To see which memory versions exist under a memory store on Amazon Bedrock, a developer sends a GET request whose path names the store and stops at the `memory_versions` segment. The store's ID goes where `{memory_store_id}` appears, and the whole path begins with `/anthropic/v1`.

```
GET /anthropic/v1/memory_stores/{memory_store_id}/memory_versions
```

The Claude API reference documents this call among its beta Amazon Bedrock endpoints, under the name List Memory Versions.